**Worker tool scoping in a Managed Agents orchestrator team**

Tool scoping restricts the workers in a Claude Managed Agents (beta) orchestrator team to `web_search` and `web_fetch`. In such a team a frontier-model orchestrator plans, and cheaper worker agents read web pages. The scoping does two jobs. It keeps the cheap model from wandering into bash or the filesystem, and it forms the security boundary. Workers take in arbitrary, untrusted pages, so they should be able to search, fetch and report back, and nothing more. The orchestrator, which reads those reports, is defined with no tools of its own.